A Windows user who sees leftover text in Claude Code should first consider what kind of session it is. Background sessions and agent view get full repaint automatically on Windows, meaning each frame redraws all cells. An interactive session started directly in fullscreen rendering, the research preview mode, does not get it on its own, and that is the one Windows case where setting `CLAUDE_CODE_ALT_SCREEN_FULL_REPAINT=1` is called for.